Querying business data through shared metric definitions, and feeding live data into reports, dashboards, and automations, is the stated purpose of one plugin in the Claude marketplace. Those common definitions form what its listing calls a semantic layer, which queries pass through. The plugin is named Motley. Motley Stories AG is its maker, and the marketplace marks it as Anthropic verified.